The network team at a hotel group announces that the outbound gateway will get a new signing authority next Tuesday. A developer remembers that the containers connecting Claude to the booking system have the current certificate baked in, and she needs a plan for the switch.

For Claude Enterprise MCP tunnel stack images built for a forward proxy, a change of the proxy's CA (certificate authority) takes two rounds. Each round repeats only the five steps that add the CA to the images.

Before the change, she puts both the old certificate and the new one in `forward-proxy-ca.crt`, builds, pins the digests and applies the change to the running install. That file holds two CAs at no other time. Once the forward proxy has moved to its new CA, she leaves only the new certificate in the file, then builds, pins and applies again.